Five minutes was the time one Figma product manager said she needed to prototype a new product flow. By her account, the job could not previously have been done by her alone, since a product manager would have needed support from design and engineering. The tool was Figma Make, and the speaker, quoted in Anthropic's case study on Figma, was its product manager, Holly Li.